Authorization and token exchange go to different URLs in the OAuth code flow of a Zoom Team Chat integration that sends messages as a user through the Team Chat API. The Zoom plugin for Claude, in Anthropic's knowledge-work-plugins GitHub repository, spells out which is which for this user type in its Team Chat get-started guide. To authorize, the integration uses `https://zoom.us/oauth/authorize`. To exchange for a token, it uses `https://zoom.us/oauth/token`.